**How to download a transcript or audio file from a Zoom cloud recording**

These steps follow the REST API recordings reference in the Zoom plugin of Anthropic's knowledge-work-plugins repository.

1. **Check the scope.** A scope is a named permission for API access. The reference names `recording:read` as the scope required to view or download recordings. Its other recording scope, `recording:write`, is for deleting recordings.

2. **Request the meeting's recordings.** Put the meeting's ID into the path of this call, which gets the cloud recordings of that one meeting:

   ```bash
   GET /meetings/{meetingId}/recordings
   ```

3. **Pick the file by its type.** The response includes multiple file types. For a VTT transcript, look for `audio_transcript`. For sound alone, `audio_only` is an audio file in M4A format. The reference describes `chat_file` as the chat transcript and `timeline` as the meeting timeline. Two types are therefore called transcripts, `chat_file` for the chat and `audio_transcript` for the VTT file, so it is worth confirming which one the integration needs.

4. **Call the download URL with a token.** The download URL comes from the recording files, and the access token goes in the `access_token` query parameter:

   ```bash
   # Get download URL from recording files
   GET {download_url}?access_token={token}
   ```

The reference attaches a note to the last step: "Download URLs require authentication." Holding the URL is therefore not enough, and the request has to be authenticated, which the call above does with the token.